**Q: I tweaked parameters inside my Java tool runner loop and the response I had just received vanished from the conversation. Why?**

That is the effect of `setNextParams()`. In the beta tool runner of Anthropic's Java SDK, which automates the tool-calling loop for the Claude API, `runner.params()` returns the current parameters and `runner.setNextParams()` swaps in new ones for the next iteration.

When you call `setNextParams()` from the loop body, the runner treats the turn as managed by you. It skips the automatic append of the assistant message and tool results, throws away the message it just yielded, and sends exactly the parameters you supplied on the next request. This suits retrying a turn. If you want the turn to count, the messages you pass must include the assistant message and a tool result.